**Using a tool other than the pre-configured one**

A user of the HR plugin from Anthropic's knowledge-work-plugins repository is not limited to the MCP servers that come set up in `.mcp.json`. Another server will work as long as it belongs to the same category of tool. This is possible because the workflows name kinds of tools, for example email, an applicant tracking system (ATS) or a human resources information system (HRIS), instead of particular products. The repository's term for plugins built this way is "tool-agnostic".